**Q: Marketing teams already have loads of dashboards. What gap was Supermetrics trying to fill by connecting its data to Claude?**

The gap was the questions nobody planned for. Supermetrics, which builds marketing data infrastructure, had customers with no shortage of dashboards. Founder and co-CEO Mikael Thuneberg explained the limit in Anthropic's case study on the company: "Dashboards are fixed: they answer the questions their designer anticipated, and nothing else." When a marketer had a question that a dashboard didn't anticipate, there were two options, waiting on a technical colleague or exporting and reconciling the data by hand. The Supermetrics Claude connector addresses that problem by letting the marketer put the question to Claude in conversation.